Priyanka writes the handover note for the night shift at a print-on-demand shop. Their order-proofing agent on Claude Managed Agents was flagged by risk detection and paused, and she has now fixed it, clicked **Resume**, and confirmed with **Resume agent**. She is about to write "resolved, agent will stay up."

That promise depends on a setting. Risk detection has an option called automatic pause, and while it is on, the next check can pause the agent again. Resuming allows new sessions and lets stopped ones continue at their next message, with no guarantee that the agent remains running.

Her note should say whether automatic pause is on. It matters because another pause would stop running sessions, block new ones, and end the sandboxes of all the agent's sessions.